Kwame, a release engineer, keeps a spreadsheet that records which pipeline run produced each published version of his company's Model Context Protocol (MCP) server. He would rather have those notes travel with the published entry.

The MCP Registry, currently in preview, supports this through custom metadata. Anything placed under the following key is preserved when publishing:

```
_meta.io.modelcontextprotocol.registry/publisher-provided
```

It exists so that publishers can include metadata specific to their own publishing process, which describes Kwame's pipeline notes well.

One limit matters: the custom metadata may be at most 4KB, which is 4096 bytes of JSON. Exceeding the limit makes publishing fail. A short run identifier fits easily, but Kwame should leave out a full build log or anything else that could push the JSON past 4096 bytes.